**Running Claude Code web, mobile and desktop sessions on your own machines**

Customers on Team and Enterprise plans can have Claude Code sessions from the web, mobile and desktop run on machines or in containers of their own. This capability arrived in Claude Code 2.1.224 under the name self-hosted environments. The command that makes a machine or container into such an environment is `claude self-hosted-runner`:

```bash
claude self-hosted-runner
```